Yusuf freelances for three clients: one calls Anthropic directly, one is on AWS and one is on Google Cloud. He keeps three copies of the same agent definition and wonders whether he has to.

He doesn't. Anthropic's Create Agent examples for the Managed Agents beta use an identical JSON body on all three platforms, with the same `anthropic-version: 2026-10-21` and `anthropic-beta: managed-agents-2026-04-01` headers. Only the URL, authentication and workspace handling change.

- **Claude API:** `https://api.anthropic.com/v1/agents`, with `Authorization: Bearer $ANTHROPIC_API_KEY` and no workspace given in the example.
- **Claude Platform on AWS:** `https://aws-external-anthropic.$AWS_REGION.api.aws/v1/agents`, with SigV4 signing and the workspace in the `anthropic-workspace-id` header.
- **Google Cloud (Anthropic managed):** a `claude.googleapis.com` URL with the project and workspace ID in the path, and a bearer token from `gcloud auth application-default print-access-token`.

Yusuf keeps one body and three small wrappers.